`/law-student:cold-start-interview`, from anthropics/claude-for-legal, supports pause and resume. When the student says "pause", "stop" or "let me come back to this", the skill has Claude write a partial configuration to `~/.claude/plugins/config/claude-for-legal/law-student/CLAUDE.md` with this comment at the top:

```
<!-- SETUP PAUSED AT: [section name] — run /law-student:cold-start-interview to resume -->
```

Unanswered fields get `[PENDING]` markers, which are distinct from `[PLACEHOLDER]`. On a re-run, Claude offers to pick up where the student left off or start over, and it does not re-ask questions already answered.